**When `@Claude` posts a notice or stays silent in a channel**

Someone mentions `@Claude` in a Slack channel of a paired workspace and gets either a notice or nothing, not an answer. One cause is that the channel or its workspace is still on the Legacy version, the retired earlier Claude in Slack. An admin resolves this by opening the channel's page under **Claude's access > Channels** and setting **Claude Tag version** to **New** on the **Advanced** tab, which selects Claude Tag. If the channel inherits the setting, the same change is made on its workspace's page.